# Briefing: Literature Searches in the Later Planning Phases

The Skill 9 Meta-Framework in Anthropic's Bio-Research plugin (scientific-problem-selection skill) schedules literature searches at numbered stops called Literature Integration Points. Three of them fall in Phases 5 through 9, and each serves a different purpose.

**Point 4 comes during Parameter Strategy (Skill 4).** The researcher reads for lessons about constraint: how successful projects handled parameters, what parameter choices produced breakthroughs, and what over-constraints led to failures.

**Decision Tree Planning (Skill 5) has no major search.** In this phase of about 2 days, the researcher maps the decision tree, finds the major branch points, sets criteria for each decision, establishes a Level 1 / Level 2 rhythm and creates protocols for getting unstuck, all recorded in a 1-2 page Decision Tree Map. The exception is when specific decision points turn out to need technical information.

**Point 5 comes during Adversity Preparation (Skill 6).** Here the search is for historical examples of productive pivots, for ways that others capitalized on adversity, and for second-generation projects that emerged from failures. The phase delivers a catalog of anticipated crises, upgrade strategies for each one, a map of the project ensemble (a family of related projects), and resilience rituals and protocols.

**Point 6 comes during Integration and Synthesis (Skill 8).** It collects the final references for the integrated plan, key papers for each of the plan's sections, and communication examples from leaders in the field. The checkpoint for that phase concerns communication and fit. It asks whether the researcher can present the project compellingly in 1 minute, in 5 minutes and in 1 page, and whether all the pieces fit together coherently.